**Q: Once a plugin exists, are follow-up versions checked less strictly? Our bundle has grown a lot since the first upload.**

No. The Claude Enterprise Plugins API applies the same upload requirements to a new version as to a brand-new plugin. An upload to `POST /v1/organizations/plugins/{plugin_id}/versions` that breaks those requirements is rejected with `400`.

Size has its own status code. When the request body is larger than 200 MB, the response is `413`, so a growing bundle is worth measuring in your build before you send it. A version upload also adds one check on top of the shared requirements: the manifest's `name` must equal the existing plugin's `name`.